**Can any model serve as a Claude refusal fallback?**

Yes, when the SDK performs the retry. Any model can be named, and as many entries can be listed as the application needs. The cost differs, though: a model that is not one of the permitted fallback models is billed at the normal price, with no credit. Developers who want the credit should therefore check each entry against the permitted fallback models. The setting in question is the fallback list of the client-side refusal fallback middleware, a beta feature of the Claude SDKs.